Which model leads is what distinguishes the two measured ways for a pair of Claude models to outdo a single one. When the cheaper model drives the loop and calls a frontier model for difficult decisions, the design is an advisor. When the frontier model does the planning and hands bulk work to cheaper workers, the design is an orchestrator. Anthropic measured exactly these two, and both need the validation owed to a change of architecture.